**Where does `http.sslBackend` go so Claude Desktop's marketplace clone picks it up? Windows fleet.**

Put it in git's system-level configuration file, on every device. Claude Desktop on 3P skips settings made with `git config --global` when it clones a git plugin marketplace, so `http.sslBackend` and any other setting that the clone needs have to live at the system level.

On Windows, open a terminal as an administrator and write each setting like this:

```powershell
git config --system <key> <value>
```

Once the settings are in place, click **Retry** in the banner on the **Plugins** page to load the marketplace without restarting the app.